The 400 approval errors of Enterprise Frontier Safeguards (EFS) on Claude Platform, `storage_not_approved` among them, come with four causes to check in a workspace with EFS on. The request may lack an approved user profile ID. It may be the platform's own request, which shouldn't go through that workspace. The `storage` or `human_review_exemption` feature may still read `inactive` after a few minutes, which calls for the inactive-feature fix. Finally, refusals may persist a few minutes after both features are `active`, and then the platform asks its account team.